**Q: Where does code shared by both commerce agents live?**

It lives in the `commerce-common` package of the anthropics/commerce-agents repository, found in the `commerce-common/` directory and imported in Python as `commerce_common`. The repository has two roles, a shopping agent for customers and a merchant agent for back-office staff, and this package holds what both of them use: config, fencing, memory, skills, grounding, presentation, the executor frame and events. Role-specific pieces, such as each agent's prompt, tool contracts and backend interface, sit in `shopping-agent-core` and `merchant-agent-core` instead.